**Worked examples: from raw data to a linked model in Crunched**

Crunched, an AI Excel analyst built on Claude, combines two jobs. It gathers data from PDFs, images, web sources, third-party financial data providers and customer-specific databases. It also builds and edits models by filling templates, linking into input sheets or constructing valuation models, business cases and analyses from scratch. Three examples from Anthropic's case study of the company show the jobs together.

**Example 1: a private equity associate.** The associate uploads an information memorandum and builds an LBO (leveraged buyout) model with granular drivers and assumptions tailored to the case, ready for a first meeting. Should a counterpart send a model, Crunched can link its "management scenario" into the associate's own LBO.

**Example 2: a consultant.** The task is to size the total addressable market for online beauty products in Florida. Crunched builds a fully linked model with granular assumptions, verifiable rationales and clickable links. One management consulting firm built such market sizing models in hours instead of days. When the job is reviewing a business model, Crunched can assess whether its assumptions are optimistic, realistic or pessimistic, with rationales and source links.

**Example 3: a real estate investor.** A deal-specific task paired automated model building with web-based company research. The case study reports that it fell from 10 hours to 1 hour, a 10x speed improvement. The case study's headline gives 10+ hours reduced to 1 hour for the core workflows of a $100M real estate transaction analysis, including tenant research, valuation model building and analysis error validation.